A call that "waits on you", in a Claude Managed Agents session with async tools (beta, select models), needs a confirmation or a result from your application. In a self-hosted sandbox, it may need that from your worker. Your client has to answer every such tool call at the time its event arrives. Because of this requirement, a client that you already have might need an update before you use it with async tools.